# Code review: an EFS bucket attach script

A pull request adds a Python script that uses the Admin API to attach an Amazon S3 bucket to a workspace, for customer-owned storage under Enterprise Frontier Safeguards (EFS, in beta). The author plans to send production traffic as soon as it returns.

```python
client = anthropic.Anthropic()

workspace = client.beta.organization.workspaces.update(
    "wrkspc_01JwQvzr7rXLA5AGx3HKfFUJ",
    inference_data_privacy={
        "safeguards_storage": {
            "type": "external",
            "external_storage_id": "estrg_01SDCCSbTxrXDpWc1phhtcfK",
        },
    },
    betas=["efs-2026-10-01"],
)
```

**What is right.** The call maps to `POST /v1/organizations/workspaces/{workspace_id}`, sets `safeguards_storage` to type `external` with the bucket's ID, and passes the `efs-2026-10-01` beta. When an attach succeeds, the bucket's status becomes `active`.

**Add the review setting.** EFS works with Anthropic Human Review turned off, and attaching through the API doesn't switch it off for you. Put `"human_review": {"type": "disabled"}` inside `inference_data_privacy`. From then on, our team reviews this workspace's Safety Cases.

**Check the credentials.** The first attach that succeeds ties the bucket, its name, its KMS key and its IAM roles to the organization behind the key or token. Treat that as permanent, and verify the organization before running the script.

**Hold production traffic.** An attach is not immediate. In the interval, Sealed Safety Data from a workspace that had no safety data bucket might be written to Anthropic-managed storage. Anthropic's servers pick up the change at different times, so send only test requests without sensitive data until 10 minutes after the first new object arrives.

**Surface failures.** Report `error.details.error_code` and the `message`. A failure with a documented attach code leaves everything unchanged unless the `message` lists saved changes.